# Design note: how managed settings hold up in Claude Code

Managed settings are the Claude Code settings that an organization deploys to its members. This note covers what an administrator can rely on and how to verify delivery.

**Delivery.** There are three routes: a `managed-settings.json` file, an MDM policy, or server-managed settings.

**Authority.** Managed settings occupy the top precedence level. A developer cannot replace a managed key by editing user, shared project or project local files, nor by passing JSON with `--settings`. Plan for two exceptions:

- A dedicated flag such as `--model` is able to change some managed keys for a single session.
- For a few security-sensitive keys, a stricter value set at a lower level wins over the managed value.

**Behavior under mistakes.** An invalid entry does not switch the policy off. Claude Code continues to enforce the rest of the file, and some keys drop to a stricter value until the entry is repaired. This applies to invalid entries only; a managed document that fails to parse as JSON is handled as its own case.

**Verification on a machine.** Have the developer run `/status` inside Claude Code and read the `Setting sources` line on the **Status** tab. The line lists the sources currently in use, with labels such as `User settings` and `Project local settings`, and omits empty files. When managed settings are active, their entry states the delivery route in parentheses. The label `Command line arguments` indicates that the session was launched with the `--settings` flag, whose values rank below managed settings and above the developer's files.